A 400 error on a continue request of a Claude API message thread (beta) can come from repeating the system prompt or the tool definitions. Even a `null` value for `system` or `tools` is rejected on a request with `"type": "continue"`. The API accepts these two only when the thread is created, along with whatever `cache_control` breakpoints you place on them. For that reason they form the group called create-only fields.